`main.log` is the application log of Claude Desktop on third-party (3P), and it is one of two places to look when the app shows a configuration error. The other is **Help → Troubleshooting** in the app. The location of the log depends on the operating system:

* **macOS**: `~/Library/Logs/Claude-3p/main.log`
* **Windows**: `%LOCALAPPDATA%\Claude-3p\Logs\main.log`
* **Linux**: `~/.config/Claude-3p/logs/main.log`